**Q: One dial for speed, spend and smarts on Claude Fable 5: does that exist, and where do I set it for different jobs?**

It does, and it is called effort. On Claude Fable 5, effort is the primary control for trading intelligence against latency and cost. Match the level to the job:

- `high` is the default choice for most tasks.
- `xhigh` is for the workloads that are most sensitive to capability.
- `medium` or `low` suits routine work.

A team running several pipelines on Claude Fable 5 might therefore keep its general coding agent at `high`, reserve `xhigh` for its hardest design problem, and drop repetitive chores to `medium` or `low`.